Both a direct Messages API call and a Managed Agents turn can be cut short when a safety check on Claude Platform declines the request. In the first case the response has `stop_reason` set to `refusal`, and in the second the turn ends and the session goes idle. This happens on select models, with a status of available or beta according to the API in use. The feature is called classifier refusals, and it is always on for each of the two APIs.